At a translation bureau, a project manager pressed "halt" on a document job that had already stopped for cost reasons. An hour later she approved more spend, but the job's workflow run never moved, and the progress screen kept waiting for a restart signal.

The bureau uses Claude Managed Agents (beta), where the cost stop is a session budget and the halt button sends `user.interrupt`. An interrupt can pause open workflow runs, including when the session is already at its budget. Changing or removing the budget resumes only what the budget paused, so a run that the interrupt paused stays put and receives no `workflow_run.status_running` event from the update.

Recovery takes two steps, in this order:

1. Change or remove the budget with a session update.
2. Send a `user.message` asking the agent to continue its runs.

The order matters because `user.message` is rejected with a 400 error while the session is at its budget.